Aiko administers a lab of Linux machines and must decide which ones can run vulnerability scans from a terminal. Some are recent Ubuntu 24.04 desktops, and others have old kernels.

The Claude Security plugin's `claude-security` command scans inside a sandbox that exists only on Linux. Each machine has to pass three checks:

* Kernel 5.19 or later, on x86-64 or arm64
* Python 3.10 or later
* An account that isn't root

Ubuntu 24.04 and later releases need one extra flag, `--sudo`, which uses `sudo` to set the sandbox up:

```bash
claude-security --provider anthropic --sudo
```

The `anthropic` value stands for a paid plan or Anthropic API access. On machines that fail any check, Aiko tells users to run the scan inside a Claude Code session with the same plugin.